The Claude Academy connector, which lets Claude search and read Anthropic's learning site, is added in Claude on the web and desktop in three steps:

1. Open Customize → Connectors and choose Discover.
2. Find Claude Academy and click Connect. No sign-in follows, and it is ready immediately.
3. In a chat, open the tools menu and confirm that Claude Academy is enabled.

On Team and Enterprise plans, an organization owner or admin may need to enable the connector for the organization first.